**From a changed frontier to a first fix: the topics of the Cyber 101 workshop**

The topics of "Claude for Security Leaders: Cyber 101 Virtual Workshop with Tenex", a session from Anthropic and its partner Tenex, run from the general state of security down to the handling of individual findings.

The broadest topic belongs to JJ Englert of Tenex, who describes where the security frontier is and what changed during the year. Englert explains why an exploit that once took weeks can now take an hour. The same talk covers why defense "has to be a loop and not a queue" and where the judgment of a security team still matters most.

A second topic is how Claude Security works. According to the workshop description, the product does three things with a vulnerability: it finds it, checks that it is real, and tracks it until it is fixed. A demo of the Claude Security plugin accompanies this part.

The third topic narrows to a practical question, which is where a team should start. The workshop explains why to begin with one important app that the team can fix fast. It also covers the questions that decide which finding goes first.

Ordering findings then becomes an exercise. In the hands-on portion, attendees triage a realistic week of security findings together with Claude. Triage here means sorting the findings, ranking what matters and deciding who fixes what. The practice data is entirely fictional.